# Configuration review: a hand-written setup moved over from Agent Platform

An administrator drafted these Claude Desktop on 3P keys to switch from Google Cloud's Agent Platform (formerly Vertex AI, managed by Google) to Claude Models on Google Cloud (Anthropic managed), the Anthropic-operated Claude API billed through Google Cloud. The intended method is a credentials file.

| Key | Draft value |
| - | - |
| `inferenceProvider` | `anthropicGoogleCloud` |
| `inferenceAnthropicGoogleCloudProjectId` | `example.com:design-tools` |
| `inferenceCredentialKind` | `interactive` |
| `inferenceCredentialHelper` | `/opt/keys/claude-sa.json` |
| `inferenceVertexRegion` | Carried over from the old setup |
| `inferenceModels` | Carried over from the old setup |

**Provider.** The value `anthropicGoogleCloud` is correct.

**Project.** This key accepts the project's ID or number, but this ID contains a colon, so use the number.

**Workspace.** `inferenceAnthropicGoogleCloudWorkspaceId` is missing. Every method needs it, and its value starts with `wrkspc_`.

**Credential kind.** `interactive` means in-app Google sign-in. A credentials file takes `vendor-profile`, which gcloud sign-in also uses. The third value, `helper-script`, is for helper scripts.

**File path.** `inferenceCredentialHelper` holds a helper script's absolute path. The credentials file's absolute path belongs in `inferenceVertexCredentialsFile`. The keys `inferenceVertexOAuthClientId` and `inferenceVertexOAuthClientSecret` serve in-app sign-in and aren't needed here.

**Region.** The carried-over value doesn't redirect anything. Claude Desktop sends this provider's requests to the `global` location at `claude.googleapis.com`, even when `inferenceVertexRegion` or `inferenceVertexBaseUrl` is set.

**Models and approach.** The three `inferenceVertex` keys that this provider uses have the same names on Agent Platform, which makes editing the old setup tempting. Write a new configuration instead, with Claude API model IDs such as `claude-sonnet-5-5`.